**Comparison: list-submissions and analyze-submissions in Form Creator**

Form Creator, a plugin for Claude that works with Jotform forms, includes two skills (named parts of the plugin) that deal with submissions, meaning the responses people send in through a form. They differ in what they return.

| | list-submissions | analyze-submissions |
|---|---|---|
| Purpose | Shows the responses that a form received | Answers questions about what people answered |
| Examples of output | The latest entries, or the entries from a date range | Counts, averages, ratings, trends, common themes or a summary |
| Time examples in the description | Latest entries; a date range | This week's responses |

The list-submissions skill is intended for a user who wants to see or read individual submissions. Someone who runs a feedback form and asks to read the newest entries is making a request of this kind, and so is someone who asks for everything received between two dates.

A request for the average rating on that same feedback form is a different task and belongs to analyze-submissions. So does a question about the themes that recur in the answers, or a request for a summary of what came in this week.

Both skills sit within a broader claim in the plugin's marketplace listing, which says that Form Creator can review responses, compare answers, and export selected submissions. The export formats that the listing names are CSV and Excel.